**The `claude` command still runs after removal**

A terminal that still launches `claude` after Claude Code was removed probably has one of two leftovers: another copy installed separately, or a shell alias that an older installer created. Checking for conflicting installations is how to locate and remove it. The removal itself should match the way the program was installed, whether that was the native installer, Homebrew, WinGet, npm, or a Linux package manager (apt, dnf, or apk), because Claude Code's uninstall instructions are given per installation method.